**Troubleshooting a legal summarization pipeline built on the Claude API**

**Symptom: a document is larger than Claude's context window.**
The context window is the amount of text that the model can work with in one request. Use meta-summarization, a chunking method. Cut the document into smaller pieces, have Claude summarize each piece separately, and then combine those partial summaries into a single meta-summary of the whole document. The technique is essential for documents that exceed the window, and also when you summarize multiple related documents together.

**Symptom: the document fits, but the summary leaves out important details.**
Try meta-summarization here too. A document that fits in context does not strictly need it. Even so, the final summary built from chunk summaries often includes significant points that a one-pass summary missed.

**Symptom: a large collection takes too long to process.**
Long documents with a high token count might each need as much as a minute for a summary, and that time adds up when calls run one after another. Issue the API calls in parallel instead. Anthropic's rate limits tell you how many parallel calls are possible, so check them before choosing the level of concurrency.

**Symptom: some incoming files never yield text to summarize.**
Check whether the extraction step handles only PDFs. Legal documents can arrive as PDFs, Word documents, text files and other formats. The data extraction pipeline has to be able to convert all the file formats that you expect to receive, so compare its supported formats with your actual intake and add what is missing.